**Why would Rogo bother grading a model's working? If the number's right, it's right.**

In Rogo's view, a correct number that can't be traced is unusable. Alex Wang, Applied AI at Rogo, put it this way: "A wrong answer with a clean derivation gets fixed in a minute, while a right answer with no derivation cannot be trusted and so cannot be used." Rogo, which operates an AI platform for financial firms, therefore scores each step of a task in BigFinance Bench, its benchmark of finance research tasks. Anthropic's article "How to evaluate new models" says that scoring each step gives Rogo a clearer picture of a model's actual performance.